**Q: What should I see on screen when Step 3 of Anthropic's clinical-trial-protocol skill wraps up?**

Step 3 of the clinical-trial-protocol skill in Anthropic's anthropics/healthcare repository ends by telling Claude to display a concise summary. It is meant to show the intervention name, the protocol version and date, the Step 3 completion status, the sections completed, the updated protocol file with its size, and a DRAFT disclaimer. It also gives next steps: review the intervention details, then continue to the fourth step for assessments and statistics. The skill's example output begins this way:

```
✅ Step 3: Intervention Details - COMPLETED

Intervention: [Name]
Protocol: Version 1.0 Draft (2025-12-03)
```